When a work or school account can't sign in to Microsoft 365 from Claude, the troubleshooting extends to your standing with Microsoft and your organization's rules. For Claude's Microsoft 365 connector, which links SharePoint, OneDrive, Outlook, and Teams to Claude, that means verifying two items: whether your Microsoft 365 license is active, and what your organization's third-party app policies say. Both items are checks for work or school accounts specifically.